An `.lsp.json` file inside a Claude Code plugin names the command that starts a language server and the file extensions that the server handles. Writing such a plugin is the way to connect a server for a language that has no official code intelligence plugin. Once it is written, load it with `--plugin-dir` or publish it to a marketplace. Like the official ones, it serves terminal sessions, since Claude Code doesn't start plugin language servers in cloud sessions.